**Cache diagnostics support in the `ant` CLI**

*Question:* Cache diagnostics in `ant`: which version first had it, and was it beta?

*Answer:* Version 1.8.0 of Anthropic's `ant` CLI (anthropics/anthropic-cli), released on 2026-05-13, added API support for cache diagnostics, and the feature was in beta at that time. Support for that beta was the one feature listed for 1.8.0. The status changed later: version 1.36.0, released on 2026-09-28, reported cache diagnostics as generally available (GA), with `diagnostics` on `Message` and `MessageCreateParams`. In short, 1.8.0 marks beta support in May 2026, and 1.36.0 marks the GA shape in September 2026.